One account's balance looks a few days older than the others, and the analyst preparing a portfolio write-up worries that a later reader will take every figure as settled. The Rebalance Rationale Memo in the Claude for Financial Advisors plugin from Anthropic gives such doubts a place of their own: section 6a, Open Data-Quality Items.

It lists any valuation, timing, or reconciliation concerns flagged during Step 1 of the portfolio-rebalance-review skill "that a reviewer should know before relying on this memo's numbers". A stale balance flagged in that step would appear here as a timing concern. When no concerns were flagged, the section states "none identified". Section 6a sits after Client Restrictions Honored and directly before the Approval table, so a reviewer reading in order meets the caveats ahead of the sign-off.